**Stand-up notes: five questions the team raised about the Anthropic Python SDK**

*Attendees: Mei, Daniel, Farah, Olu. Topic: the internal chat tool written in Python.*

**Mei** could not find a Microsoft Foundry extra to install. There is nothing to find: `pip install anthropic` already covers Foundry. Extras, the bracketed add-ons to the pip command, are how the AWS and Google Cloud integrations get installed.

**Daniel** asked which extra the Google Cloud pilot needs. That depends on who manages the offering. Claude Models on Google Cloud (Anthropic managed) takes `pip install "anthropic[google_cloud]"`, and Claude Models on Google Cloud (Google managed) takes `pip install "anthropic[vertex]"`. He will confirm which one the pilot uses.

**Farah** found an old prototype built on a 0.x release and wants to reuse it on v1. The jump includes breaking changes, so she will first read the list in the v1 migration guide at `https://github.com/anthropics/anthropic-sdk-python/blob/main/MIGRATION.md`.

**Olu** wondered whether authentication has to mean a key in an environment variable. Workload Identity Federation is another of the authentication options, and he will look into it.

**Mei** then demoed live output using the streaming helper, entered as a context manager on the async client:

```python
import asyncio
from anthropic import AsyncAnthropic

client = AsyncAnthropic()

async def main() -> None:
    async with client.messages.stream(
        max_tokens=1024,
        messages=[{"role": "user", "content": "Say hello there!"}],
        model="claude-opus-5-6",
    ) as stream:
        async for text in stream.text_stream:
            print(text, end="", flush=True)
        message = await stream.get_final_message()
        print(message.to_json())

asyncio.run(main())
```

`text_stream` feeds the chat window, while `get_final_message()` supplies the completed message, which `to_json()` renders for the conversation history.